**Worked example: one change through the PR Review Toolkit**

A developer edits an API client, including its try/catch blocks, and follows the workflow recommended in the README of Anthropic's PR Review Toolkit plugin (`pr-review-toolkit`), a set of six review agents.

With the code written, the developer asks for code-reviewer before committing:

```
"Review this code before I commit"
```

Suppose the agent covers far more files than were edited. The README's remedy is to specify the files, reference the PR number or branch, or mention "recent changes" or "git diff", so the developer asks again:

```
"Review my recent changes"
```

After fixing the issues, the developer brings in silent-failure-hunter. The README recommends it before a commit only if error handling changed, which is the case here.

Next the developer adds tests, the step the workflow pairs with pr-test-analyzer, and writes documentation, the step it pairs with comment-analyzer. Multiple agents can be requested in parallel, which the README describes as faster:

```
"Run pr-test-analyzer and comment-analyzer in parallel"
```

Had one review needed to inform another, a sequential request would fit instead:

```
"First review test coverage, then check code quality"
```

When review passes, code-simplifier polishes the code. Creating the pull request is the last step of the workflow.